**Pairing session transcript: an inventory tool that spans workspaces**

Two developers are building a Rust command-line tool with the beta `anthropic` crate for the Claude API. Their API key isn't scoped to a single workspace.

**Mira:** The key covers more than one workspace. How do we say which one a request belongs to?

**Tomas:** There are two ways. Call `.workspace_id("wrkspc_...")` on the params of every request, or put it on the client as a default header:

```rust
let client = anthropic::ClientBuilder::from_env()
    .default_header("anthropic-workspace-id", id)
    .build()?;
```

**Mira:** The header looks shorter. Can the whole tool use that client?

**Tomas:** Not the parts that call the Admin API, because it refuses `anthropic-workspace-id`. Those calls need a client without the header. `Client::from_env()` gives us one with no arguments, or `Client::new(key)` if we pass the key explicitly. We build a client once and clone it instead of constructing one per call.

**Mira:** Is the Admin API in the default install?

**Tomas:** It takes an extra command, `cargo add anthropic --features admin`. That comes on top of `cargo add anthropic` and `cargo add tokio --features macros,rt-multi-thread`. The SDK is async only, and the build machine needs Rust 1.94.1 or later plus a C compiler.

**Mira:** One more thing. My inventory looks short. I awaited `list()` and printed what came back.

**Tomas:** That is a single page. Swap `.await` for `.auto_pager()` and loop on `try_next().await?`, and the SDK walks through every page.